The Client ID of a user-assigned managed identity appears in three places when Azure Kubernetes Service (AKS) pods use Entra Workload Identity for the Claude API. You put it in the Kubernetes service account's `azure.workload.identity/client-id` annotation, the `azure-workload-identity` webhook injects it into the pod as `AZURE_CLIENT_ID`, and Microsoft Entra returns it as the `azp` claim of the v2.0 token. Read it with the Azure CLI:

```bash
IDENTITY_CLIENT_ID=$(az identity show \
  --resource-group <RESOURCE_GROUP> \
  --name claude-inference-identity \
  --query clientId -o tsv)
```